`disableConfigDeprecationWarnings` is a Claude Desktop managed setting that hides deprecation warnings. In v19.39161.1 (2026-12-17) it was extended to also hide the new warnings about older servers and SSH methods. It did not suppress everything: a final reminder still showed in the 24 hours before Claude may stop supporting those servers and methods.